Two kinds of GitHub access confuse the author of a dependency upgrade bot. The bot should edit the project's files and also call GitHub's tools, and she assumed one stored login would be wired to both.

Claude Managed Agents keeps them in separate places. The credential for the GitHub MCP server (GitHub's tool server) belongs in a vault, the platform's store for MCP credentials, attached with `vault_ids`. The token for the mounted repository is set as `authorization_token` on the resource itself. One beta call in the Ruby SDK carries both:

```ruby
session = client.beta.sessions.create(
  agent: agent.id,
  environment_id: environment.id,
  async_tools: {type: "enabled"},
  vault_ids: [vault.id],
  resources: [
    {
      type: "github_repository",
      url: "https://github.com/org/repo",
      mount_path: "/workspace/repo",
      authorization_token: "ghp_your_github_token"
    }
  ]
)
```

`agent`, `environment` and `vault` are objects created beforehand. The agent declares the MCP server without any auth.